A bookkeeper on a Pro plan set up a recurring job in Claude and wants to check on it, then browse the add-ons available to her. Since the sidebar changed, she can't find either.

Both are in Explore, an entry in the sidebar of the new look for Claude on the web and Claude Desktop. Explore holds plugins, connectors, and skills, along with scheduled tasks and other features on the user's plan. Her recurring job is a scheduled task, found at Explore > Scheduled. Scheduled tasks are for paid plans.

The new look is in beta and rolling out gradually on Free, Pro, Max, and Ultra plans, and it isn't available on Team or Enterprise plans.